**How a runner's starting secret and API paths reach Anthropic**

When a Claude Code runner registers through the proxy, the secret it starts with is carried to Anthropic for verification. Anthropic can also receive an API request's path unredacted, though without its query string, as a runner's or session's token is swapped for an Anthropic token. Headers aren't part of the single check, or request description, that can cover a session's API connections. The swap is called token redemption, and the self-hosted Agent Proxy performs it.